The product manager's ticket for a karaoke-playlist assistant says "try Sonnet 5.5, fall back to Sonnet 5 in the test plan." The developer needs the exact strings to pass as `model` in the Python SDK's `AnthropicVertex` client.

Claude Models on Google Cloud (Google managed) identifies each model by an Agent Platform API model ID. Claude Sonnet 5.5 is `claude-sonnet-5-5` and Claude Sonnet 5 is `claude-sonnet-5`. The rest of the family is `claude-sonnet-5-6` for Sonnet 5.6, `claude-sonnet-4-6` for Sonnet 4.6, and `claude-sonnet-4@20250514` for Claude Sonnet 4, which is deprecated.

```python
from anthropic import AnthropicVertex

client = AnthropicVertex(project_id="MY_PROJECT_ID", region="global")

message = client.messages.create(
    model="claude-sonnet-5-5",
    max_tokens=1024,
    messages=[{"role": "user", "content": "Suggest three duet songs."}],
)
print(message)
```

The example uses the global endpoint. Regional endpoints serve only Claude Sonnet 4.6 and earlier models, so they can't run either model on the ticket.